**Q: Am I right that I never have to copy agent or environment IDs by hand in the assistant-ui Managed Agents quickstart?**

Correct. Provisioning is one command, using the `ant` CLI at version 1.30 or later:

```bash
ant apply agents environments
```

It creates one environment and one agent. The environment is a cloud one with pandas preinstalled. The agent uses opus, the spreadsheet-analyst prompt, bash set to `always_ask` so shell commands wait for approval, and the `show_chart` custom tool.

The command writes both IDs to `claude-lock.json`, and the app in anthropics/claude-quickstarts reads them from that file. There is nothing to paste.